**One Claude request took ages. Can I break it down into individual model runs with OpenTelemetry?**

*It used server tools, and my tracer provider is registered with the Anthropic SDK, but I see only the request itself.*

You need API tracing for that breakdown. SDK tracing records the Messages API request, but on its own it does not show the work the Claude API performs while serving it. API tracing, where the Claude API produces the spans, adds three things that SDK tracing alone lacks: each model run within a request, server tools run by the API, and MCP connector tools run by the API. Keep SDK tracing and add API tracing, and the request's spans from both sources appear in one trace.